**Two checks before you force a named tool**

Making Claude call `get_weather` in a Messages API request depends on the model and on the thinking mode. First, the model has to accept forced calls, as Claude Haiku 5.5 does. Second, the request can't use manual extended thinking (`thinking: {"type": "enabled"}`), because no Claude model can be forced in that mode. There, the approach is `auto` plus a prompt that says when the tool is needed. With both conditions met, the `tool` type of `tool_choice` does the forcing:

```json
{
  "tool_choice": { "type": "tool", "name": "get_weather" }
}
```